**Looking up and removing organization spend limits**

Removing a spend limit is a DELETE on `/v1/organizations/spend_limits/{spend_limit_id}` that yields `SpendLimitDeleteResponse`, and a GET on that same path yields the single `BetaSpendLimit`. A GET on `/v1/organizations/spend_limits`, without an ID, yields `BetaSpendLimitsPageCursor`. The Anthropic TypeScript SDK wraps these beta operations as `delete`, `retrieve` and `list`, in that order, on `client.beta.organization.spendLimits`.

```ts
// Remove one limit
client.beta.organization.spendLimits.delete(spendLimitID)
// Read one limit
client.beta.organization.spendLimits.retrieve(spendLimitID)
// List limits
client.beta.organization.spendLimits.list({ ...params })
```